**Q: I assumed the PandaDoc plugin for Claude only acts on documents and can't explain PandaDoc itself. True?**

That assumption is mistaken. Among the skills included in the PandaDoc plugin on the Claude marketplace is `pandadoc-documentation`, which exists to answer questions about PandaDoc. The listing says it handles both product and developer questions, drawing its answers from the current PandaDoc Help Center and developer documentation. It is meant for cases such as someone asking how a PandaDoc feature works or how to configure it. So an end user puzzled by a feature and a developer working with PandaDoc can both use the same skill.